`CLAUDE_CODE_DISABLE_UNCHECKED_ACTIONS_ERROR=1` opts out of a change made in version 0.3.337 of the Claude Agent SDK for TypeScript. That release made a run containing an action that auto mode could not check end with `is_error: true` and throw. It also added `auto_mode_unchecked` to the `permission_denials` entries for actions that auto mode could not check.

```sh
CLAUDE_CODE_DISABLE_UNCHECKED_ACTIONS_ERROR=1
```